A developer at an animation studio has sketched four outcomes for storyboards that artists attach on claude.ai: pass, warn, hold for review, and block. She needs to know which ones her server can express.

A file check has two. In this Inference hooks feature (beta, Claude Enterprise), the organization's AI security server returns `allow` or `deny`. On `allow`, the file proceeds as usual. On `deny`, that upload is refused: Anthropic doesn't store the file and doesn't pass that upload to Claude. Each of her four outcomes has to map to one of the two verdicts, and this effect holds with **Check files** and **Enforce verdicts** on, outside shadow mode and inside the rollout percentage.

Plain text scripts need more care. The app can read such a file itself and send its text with the message. If it also uploads a copy, denying the copy might not stop the text.